**Before I try Ralph Loop on a real repo: am I right that it can stop either on a phrase from Claude or on a cap I set?**

That's correct. A loop run by the Ralph Loop plugin from the Claude plugin marketplace continues until one of two things happens: Claude outputs the completion promise, or the loop reaches its iteration limit. You set both when starting the session:

```
/ralph-loop "your prompt here" --max-iterations 10 --completion-promise "DONE"
```

The completion promise is the text passed to `--completion-promise`, and the limit is the number passed to `--max-iterations`. With these values, the loop ends when Claude outputs "DONE" or when it reaches 10 iterations. Until either condition is met, the plugin keeps re-feeding the same prompt.